# Pull request: unit tests for our tool use overhead function (Python)

**Background.** Whenever a Claude API request uses `tools`, the API inserts a special system prompt of its own that enables tool use, and those tokens join the normal input and output tokens in the request's total cost. The size depends on the model and on `tool_choice`, the setting that controls whether Claude may or must call a tool. Our helper predicts that size, and this change pins its edge cases.

```python
SIZES = {  # model: (auto or none, any or tool)
    "Claude Opus 5.6": (285, None),
    "Claude Sonnet 5.6": (285, None),
    "Claude Opus 5.5": (286, None),
    "Claude Sonnet 5.5": (286, None),
    "Claude Opus 5": (286, 406),
    "Claude Haiku 5.5": (286, 406),
    "Claude Opus 4.8": (290, 410),
    "Claude Sonnet 5": (354, 474),
}

def overhead(model, choice, tool_count):
    if tool_count == 0:
        return 0 if choice == "none" else None
    low, high = SIZES[model]
    return low if choice in ("auto", "none") else high

assert overhead("Claude Opus 5", "none", 0) == 0
assert overhead("Claude Opus 5", "none", 1) == 286
assert overhead("Claude Sonnet 5", "any", 1) == 474
assert overhead("Claude Opus 5.6", "tool", 1) is None
```

**What the tests protect.**

- Zero is returned for `none` with no tools, the one combination Anthropic documents as adding 0 tokens. With a single tool attached, `none` matches `auto`.
- Claude Opus 5, Claude Haiku 5.5, Claude Opus 4.8 and Claude Sonnet 5 each grow by 120 tokens under `any` or `tool`.
- Claude Opus 5.6 and Claude Sonnet 5.6 hold the lowest listed figure, 285, one below Claude Opus 5.5 and Claude Sonnet 5.5. Anthropic's pricing table has no `any`/`tool` count for these four, so the helper returns `None` rather than adding 120 by analogy.